**Why can't the agent save to a new path?**

If an agent's file writes to unmapped paths in a memory store start failing, and creating a memory through `POST /v1/memory_stores/{memory_store_id}/memories` fails as well, check how many memories the store holds. Reading and editing existing entries will still succeed in this state. That combination is what a Claude Managed Agents memory store (beta) does when it is full, which happens at its limit of 10,000 memories per store.